# Why one question can take several tool turns in the Claude API

An application built on the Claude API can offer Claude several tools, which are functions that the developer describes so that Claude can ask for them. A single user question sometimes needs more than one of those tools, used one after another, because a later step depends on the result of an earlier one. The exchange then becomes a multi-turn conversation in which Claude makes several tool requests before it gives a final answer, and the application has to carry that exchange through automatically.

Consider the question "What day is 103 days from today?" in an application that offers two tools, `get_current_datetime` and `add_duration_to_datetime`. The addition cannot happen until the current date is known. In this example Claude first replies with a tool use block that requests `get_current_datetime`, and the server runs that function and sends back its result. Claude then needs more information and asks for `add_duration_to_datetime`. Once the server returns that second result, Claude has what it needs and writes the answer.

The division of labor matters. Claude does not execute the functions. It sends a ToolUse block, which is a request to run a tool, and the developer's server calls the function and replies with a ToolResult block that holds the output.

Since a question may need several rounds, the application uses a conversation loop with a simple rule. After each response, check whether Claude is asking for a tool. A response without a tool request is the final answer and ends the loop. A response with a tool request means the server runs the tool, returns the result and calls Claude again.